Just two server tools in the Claude Messages API can add URLs to the set that the web fetch tool may fetch: `web_search` and `web_fetch` itself. A developer can count the results of both, of neither, of the named tools alone, or of everything but the named tools. That choice goes in `url_sources.server_tool_results`, as type `all`, `none`, `only` or `except`, where the last two take server tool names from `tools[]`. The definition below stops web fetch results from contributing further fetchable URLs:

```json
{
  "type": "web_fetch_20260309",
  "name": "web_fetch",
  "url_sources": {
    "server_tool_results": {
      "type": "except",
      "tools": [{"type": "tool_reference", "name": "web_fetch"}]
    }
  }
}
```